A release engineer at a game studio is writing down which code Claude can read or change from the studio's Slack. One project was renamed last month, and another sits under a developer's personal GitHub account.

Get Bundle Repositories in the Claude Tag beta organization API supplies the list. A Bundle is a set of grants attached to Slack channels or workspaces, and this endpoint returns the GitHub repositories it grants Claude write access or read-only access to:

```
GET /v1/organizations/claude_tag/bundles/{bundle_id}/repositories
```

Repositories appear by their current names, so the renamed project shows under its new name. Two kinds of access are left out of the response: access to a personal account's repositories, and access that Claude's GitHub App cannot use now. The developer's personal repository will therefore be missing from his list even if the Bundle has access to it.